`initial_events` entries on a Claude Managed Agents (beta) session create request are handled exactly as if they had been posted to the send events endpoint immediately after creation. Each one is validated and persisted before the create response returns, in list order, and receives a server-assigned ID. The per-event content rules match that endpoint's rules. Validation is all-or-nothing: a single failing event causes the whole request to be rejected, and no session is created.